# How to use the Claude Code VS Code chat panel with a screen reader

**1. Check the extension version.** On version 2.1.236 or later of the Claude Code VS Code extension, the chat panel supports screen readers with nothing to configure. The terminal interface is handled separately: the Claude Code command-line interface (CLI) has its own screen reader mode, which you turn on yourself.

**2. Learn what is spoken.** Your screen reader announces four kinds of event in the chat panel:

- Replies, each one after it's complete. A code block is summarized as its number of lines.
- Requests, meaning permission prompts, questions from Claude, and plans that are ready for you to review.
- Status changes, such as Claude starting work, becoming ready for input, or queuing your message.
- Errors in the conversation, along with the usage-credits consent prompt and the flagged-request prompt.

**3. Move around the conversation.** Choose the method that fits your goal:

- To jump from turn to turn, use heading navigation. Every prompt and its reply share a hidden heading, and the heading's label is the prompt that began the turn.
- To read at your own pace, press `Tab` until focus reaches the conversation.
- To reach the newest message or a permission prompt that's waiting, open the Command Palette and run **Claude Code: Focus Last Message**, which needs extension v2.1.268 or later.

**4. Choose where an approval is saved.** Some options in a permission prompt remember your approval, and the option's label tells you where, for example "all projects" or "this session". Put focus on the option and press the `Left` or `Right` arrow key to change it. This keyboard control requires Claude Code v2.1.268 or later.